**`prependPlugins` in Claude Code managed settings**

`prependPlugins` is a list in Claude Code's managed settings. Once defined, it is the whole prepend tier, the organization's plugin tier that sits above the user tier holding a person's installed plugins. The built-in security mod `sec-default` is then placed by the list: the organization writes `sec-default@builtin` at whatever position it wants, or omits it. The sec-default README gives this example, in which `acme-guard@acme-tools` is a made-up plugin name:

```json
"prependPlugins": ["acme-guard@acme-tools", "sec-default@builtin"]
```